**Why a regex matcher fails for FileChanged**

*I set my Claude Code FileChanged matcher to `^\.env` to catch every env file. Nothing fires. Don't matchers take regex?*

For building this event's watch list, regex isn't useful. The FileChanged `matcher` does two jobs. First, Claude Code splits it on `|` and registers each piece as a literal filename in the working directory to watch. Your value therefore watches a file whose name is literally `^\.env`. Second, once a watched file changes, the same value decides which hook groups run, applying the standard matcher rules to the changed file's basename.

Spell the names out instead: `".envrc|.env"` watches exactly those two files. For files you can't name in advance, return `watchPaths`, an array of absolute paths, from a hook.